Claude's live translation, a beta feature announced on December 17, 2026, in which Claude translates out loud between two people on one phone, comes with two pieces of advice from Anthropic. Users should let the other person know that Claude is translating. They should also double-check anything important, and the reason Anthropic gives is that Claude can make mistakes.